Keeping extracted file text away from an AI security server has a cost in coverage. In Inference hooks for Claude Enterprise, that text travels in prompt frames, so the way to withhold it is to stop those frames. The server, which returns allow or deny verdicts for the organization, then never sees what members type, which tools get called, or any text an app adds to a message, and all of that goes unchecked. The setting that makes this trade is **Check prompts and tool calls**, switched from its default of on to off.